An organization that has no identity provider can still have its members connected to a plugin automatically at Claude login. A single setup by an admin is enough, provided the organization is on an eligible Team or Enterprise plan and the connector's provider supports the feature. Members with a matching email then connect when they log in. This capability is Claude's plugin auto-connect, which Anthropic announced as a beta on November 3, 2026.